**Troubleshooting Remote Control in Claude Code**

Remote Control connects a running Claude Code session to clients such as a phone or claude.ai/code. The entries below cover behavior changed in 2.1.229 (August 12, 2026) and 2.1.232 (August 13, 2026).

**The network dropped briefly.** Claude Code 2.1.232 made Remote Control keep reconnecting for about 30 minutes after a network blip, and it stopped dropping after a few blips spread across an hour.

**I resumed a conversation and Remote Control did not follow.** This is expected when another Claude Code on the same machine still has Remote Control. Earlier versions silently took it away on resume, and 2.1.232 ended that. Running `/remote-control` there moves it.

**I want my last Remote Control session back.** Use the command documented in 2.1.229, which resumes the most recent one:

```
claude remote-control --continue
```

**A session shows as `offline` or `cloud`.** Both labels come from `ListAgents`, the tool that lists sessions. Version 2.1.229 made it mark a disconnected Remote Control session as `offline` and label your cloud sessions as `cloud`.

**My session's name gained two extra words.** Another live session on the same machine already used the name you chose. Since 2.1.232, interactive sessions on one machine keep unique names, so starting or renaming a session to a taken name produces a `name-word-word` variant, and Claude Code tells you when it does this.